**`findings.resolution` for `claude/code_review`**

In a Claude Approvals policy file, the `resolution` key under `findings` can map a classifier to the people who may close its findings. The block below belongs on a rule with no `if`, beside `verdict`:

```yaml
# in .claude/approvals.yml
    findings:
      resolution:
        claude/code_review: [acme/leads, "!pr/authors"]
```

It lets members of the `acme/leads` team close the findings that Code Review reports. The quoted item `"!pr/authors"` takes the pull request's authors out of the list. People on such a list can close findings with nothing fixed, so keep it short.